A gardening-advice app's deployment script stitches together a long address from several pieces and exports it as `ANTHROPIC_GOOGLE_CLOUD_BASE_URL`. The maintainer wonders whether the string assembly is still worth keeping, since the Python service already uses `AnthropicGoogleCloud`, the SDK client (in beta) for Claude Models on Google Cloud (Anthropic managed).

The script can drop it. With no base URL set, the client derives one from the project, the location and the workspace ID. The latest version of the client also chooses, request by request, between the workspace URL and the `claudeOrganization` URL, which serves routes under `/v1/organizations/`, `/v1/user_profiles` and `/v1/compliance/`. That automatic choice applies when the base URL is left unset. After updating the client, the script exports only:

```bash
export ANTHROPIC_GOOGLE_CLOUD_PROJECT="my-project-id"
export ANTHROPIC_GOOGLE_CLOUD_WORKSPACE_ID="wrkspc_01AbCdEf23GhIj"
```